**Which log line proves that my Docker Compose MCP tunnel is using its new connect token?** *First time handling a leak on Claude Enterprise. The replacement is already in `data/connect-token`.*

Recreate the tunnel client first, then read its log. Both commands run in the install's deployment directory:

```bash
docker compose up -d --force-recreate --no-deps tunnel-client
docker compose logs tunnel-client
```

You are checking for two things in the log: a line that says `relay authenticated` must be there, and a line that says `at capacity` must not. Seeing `relay authenticated` isn't enough if `at capacity` also appears. When either check fails, look up the cause among the documented tunnel client errors before treating that host as done. Repeat the process on each host that used the leaked token.